**Some of our documents have been through privilege review and a lot haven't. How does the claude-for-legal chronology skill cope with a mix like that?**

Choose posture B, "Mixed or not yet screened", when the `/chronology` skill asks its privilege question. Claude then extracts the events and tags every entry with a `priv` flag that takes one of three values:

- `ok`: the entry comes from clearly non-privileged material.
- `flag`: it comes from potentially privileged material, meaning attorney-client, work product or common interest.
- `review`: the source is unclear.

Flagged entries are visually marked in the output. The Statement-of-Facts variant of the chronology filters them out by default.